**"Monthly product profitability" sample spec**

"Monthly product profitability" is a sample report spec in the report-builder skill of Anthropic's Small Business plugin, built from an uploaded sales export. It calculates gross margin from revenue and COGS (cost of goods sold), so the export must contain a COGS column. If that column is absent, the report shows revenue and units only and says that margin is unavailable.

```
Gross margin  =  (revenue - COGS) / revenue       [uploaded sales CSV]
```